Ben, who manages a recruiting team, had to answer Claude's questions by hand while it customized a Cowork plugin, because none of the company's chat, document or email tools were connected. He'd like less typing next time.

The cowork-plugin-customizer skill in Anthropic's knowledge-work-plugins repository anticipates this. In Phase 1, Claude searches company-internal knowledge MCPs for tool names, processes and configuration values. If no knowledge MCPs were available in that phase, and the user had to answer at least one question manually, the skill tells Claude to end with this note:

> By the way, connecting sources like Slack or Microsoft Teams would let me find answers automatically next time you customize a plugin.

Both conditions must hold for the note to appear. In Ben's case they do, so it closes his summary.